Onboarding notes for a bakery chain's ordering assistant include a short paragraph titled "Who carries our tool calls, and what do they see?" The developer writing it has Claude reaching private flour-and-supply tools through an MCP tunnel on Claude Platform, the research preview that connects a workspace to private Model Context Protocol (MCP) servers.

Three statements belong in that paragraph. First, the transport runs on Cloudflare's network. Second, Cloudflare receives connection metadata, yet request and response payloads are unreadable to it. The reason is inner TLS, an encrypted layer from Anthropic's back end that terminates at the proxy inside the bakery's network, using a certificate that only the bakery holds. Third, the feature is not eligible for zero data retention (ZDR).

The developer keeps the last two points apart: encryption limits what Cloudflare can read, and it does not change ZDR eligibility.